**What the xlsx skill provides**

The xlsx skill, as used by the Excel demo agent in anthropics/claude-agent-sdk-demos, provides five capabilities:

- Creating new spreadsheets with formulas and formatting
- Reading and analyzing spreadsheet data
- Modifying existing spreadsheets while preserving formulas
- Data analysis and visualization
- Formula recalculation using LibreOffice

The skill's files are located in `.claude/skills/xlsx/` within the `excel-demo/agent` folder.